The treasury team of a retail chain wants to ask Claude questions about hedging memos and cash flow commentary, with relevant passages looked up first. To save storage, the developer hopes to keep each passage as a short vector of 256 numbers.

Looking up passages for a model to answer from is retrieval-augmented generation (RAG), and the vectors are text embeddings. Anthropic has no embedding model, so they come from a provider such as Voyage AI by MongoDB. Its `voyage-finance-2` is optimized for finance retrieval and RAG and has a 32,000-token context length.

The storage plan conflicts with it, though: `voyage-finance-2` has a single embedding dimension, 1024. The developer can size the store for 1024 or choose a general-purpose model such as `voyage-4`, which supports 256. `voyage-finance-2` is listed under the previous generation, so its lifecycle status and recommended replacement in MongoDB's documentation are worth checking.